One email thread has a contract attorney stuck: a company lawyer discusses both a pricing plan and its legal risk, and a consultant is copied. Anthropic's privilege-log-review skill (claude-for-legal, litigation-legal plugin) treats such cases as uncertain. It keeps the privilege designation and flags the entry for the attorney (✅ + ⚠️). Its examples include:

- **In-house counsel doing both legal and business work:** the dominant-purpose call belongs to the attorney.
- **A third party present:** is that party within the privilege through common interest or agency, or does the presence waive it?
- **Mixed legal and business documents:** the attorney chooses partial redaction, full withholding or production.
- **Pre-litigation work product:** "reasonable contemplation of litigation" is fact-specific.
- **Waiver risk:** the later-sharing history is ambiguous.

The thread raises several of these questions, so it stays designated and goes to the attorney with a flag.